If you don't want keypresses such as `Shift+Up`, `Shift+Down`, `Ctrl+X =` or `Ctrl+X -` to change Claude Code's effort level, disable the shortcuts through keybindings. Each direction has more than one key, so removing only the Shift keys isn't enough. Unbind all of the keys listed for both keybinding actions, `chat:increaseEffort` and `chat:decreaseEffort`.